**I need to mock the Claude API's invite deletion call in my tests. What does a successful response actually look like?**

Delete Invite (`DELETE /v1/organizations/invites/{invite_id}`) answers with HTTP 200 and a small JSON object when it removes a pending invite. Here is an example body:

```json
{
  "id": "invite_015gWxCN9Hfg2QhZwTK7Mdeu",
  "invite_id": "invite_015gWxCN9Hfg2QhZwTK7Mdeu",
  "type": "invite_deleted"
}
```

In your mock, keep `type` fixed at `"invite_deleted"`, since it is always that value for invites, and give `id` and `invite_id` the same string, because they always match. Have the code under test read `invite_id`; the `id` field is deprecated.